"When to respond to a leak" sets a low bar for MCP tunnels in Claude Enterprise. The response should begin if you find a connect token or a setup token somewhere that others can read it, or if you suspect that someone copied one. Either condition is enough alone, and neither calls for evidence that the token was actually stolen.